The Turquoise plugin, which links Claude to Turquoise Health's healthcare pricing data, provides six tools. Its Claude Marketplace listing gives them in this order:

- `explore_knowledge_graph`
- `analyze_medical_rates`
- `analyze_drug_rates`
- `analyze_professional_rates`
- `analyze_lab_rates`
- `analyze_devices_rates`

Five of the six names begin with `analyze_` and end with `_rates`, while `explore_knowledge_graph` is the only one that follows a different pattern.